**The version-checking template**

The version-checking template in the marketplace guide of plugin-dev's command-development skill makes a Claude Code slash command detect the plugin version from plugin.json and compare it with a required minimum, 2.0.0 in the example. A lower version produces an error showing the required and current versions, an instruction to update the plugin, and an exit.

```markdown
if [  "$PLUGIN_VERSION" < "2.0.0" ]; then
  ❌ ERROR: Incompatible plugin version

  This command requires plugin version >= 2.0.0
  Current version: $PLUGIN_VERSION

  Update plugin:
    /plugin update plugin-name

  Exit.
fi
```